**Which laws does `aia-generation` apply? And what if we later roll the system out in a country we hadn't planned on?**

The skill, from the ai-governance-legal plugin in anthropics/claude-for-legal, applies the regulatory regimes listed under `## Regulatory footprint` in your practice profile, `~/.claude/plugins/config/claude-for-legal/ai-governance-legal/CLAUDE.md`. It warns that AI legal rules, risk classifications and deployment obligations vary materially by jurisdiction and are moving fast. If the system is deployed outside that footprint, or will be, the analysis may not apply as written. The same warning holds when a choice-of-law question is in play. In either case, the skill's guidance is to re-run the assessment or expand the footprint.